To record traces of what happens in a Claude Code session and have that data land in Langfuse, the Claude marketplace offers a plugin built for the job. Its tracing is compatible with OpenTelemetry, and Langfuse is the destination for the trace data it collects. Billed as "The Langfuse x Claude Code Observability Plugin", it goes by the name Langfuse Observability, and its page is claude.com/marketplace/plugins/langfuse-observability.